Lucía builds the website for a city library, and what she cares about most this quarter is that the pages work for visitors who use screen readers. She wants her automated pull request reviews to pay attention to that, and she is willing to see some less certain findings too.

Both wishes are adjustable in the Code Review plugin, listed in the Claude marketplace on claude.com. Users can customize two things by editing the configuration of the `/code-review` command. One is the confidence threshold, the cutoff on a 0-100 scale that determines which findings are posted as comments; its default is 80. The other is the focus areas: security, performance, or accessibility. Lucía would edit the command configuration to focus on accessibility and lower the threshold below 80.